An error table written by a car rental firm's developer maps anything mentioning approval to "ask for storage approval." Then the call that links the firm's bucket to the workspace of its fleet-inspection assistant returns `approval_required`, and the advice doesn't fit.

The Claude Admin API's attach request for External Storage, the customer-owned storage of Enterprise Frontier Safeguards (beta), has codes for separate approvals. `approval_required` points to Anthropic's approval to turn off Anthropic Human Review in Enterprise Frontier Safeguards, and getting that approval is covered as part of setting up Enterprise Frontier Safeguards on Claude Platform. By contrast, `grant_required` means that Anthropic's approval of customer-owned storage doesn't cover the workspace. His table needs a row for each, with `approval_required` directing the reader to the approval for turning off Anthropic Human Review.